**Comparing the starter packs of the Legal Builder Hub plugin**

A starter pack is the first set of plugins and community skills that the Legal Builder Hub plugin (anthropics/claude-for-legal) recommends at the end of its cold-start interview. The cold-start-interview skill maps six profiles to packs.

| Profile | Recommended pack |
|---|---|
| In-house commercial, tech | commercial-legal plugin and lpm-skills (matter intake, scope control) |
| Firm litigation | litigation-legal plugin and lpm-skills (matter planning, budget) |
| Privacy counsel | privacy-legal plugin and any community DPA/PIA skills |
| Product counsel | product-legal plugin and community marketing-review skills |
| Solo / small team | Lightweight skills, with triage skills preferred over full review skills |
| Builder | The raw registries and the skills-qa framework |

The first two rows both draw on lpm-skills, but for different jobs: intake and scope control for the commercial lawyer, planning and budget for the litigator. Privacy and product counsel each get a practice-specific plugin paired with community skills. The last two rows depend on team size and tooling comfort instead of practice area.

Tooling comfort has three levels in the interview. A builder writes their own skills, a tinkerer edits what is installed, and a just-make-it-work user wants things to work out of the box. Builders are expected to build and validate their own skills, so they receive the raw registries and the `/legal-builder-hub:skills-qa` framework. At the other end, just-make-it-work users receive a curated, working pack.

No row in the table is installed automatically. The skill tells Claude to display the SKILL.md description for every recommended skill and let the user choose, and it forbids installing anything until the user says yes.